**Question:** We're building a customer-facing view of Enterprise Frontier Safeguards Safety Cases. Since each case names a user profile, I assumed every message inside belongs to that customer. Safe assumption?

**Answer:** It isn't safe. A Safety Case that names one customer's user profile can list messages from your other customers as well, so rendering it unfiltered could show one customer another's messages.

Filter before display: keep only the messages your platform sent with the user profile of the customer who will see the case, and drop the rest. To work out which customer a message belongs to, look up its message ID in your platform's own log of message IDs. Your view needs that lookup for each message in the Safety Case.